**Converting a named-argument call into a raw call (PHP)**

Adding `->raw` to an existing Messages call is only half of the edit. Arguments written as `model:` or `maxTokens:` must also be rewritten, because in the Claude API PHP SDK the methods that return the HTTP response expect a single associative array. Each parameter keeps its camelCase spelling and becomes a string key:

```php
$params = [
    'model' => 'claude-opus-5-6',
    'maxTokens' => 1024,
    'messages' => [['role' => 'user', 'content' => 'Hello']],
];

$response = $client->messages->raw->create($params);
```

This array-only rule is what sets the `->raw` methods apart.